A user interface that prints only `text` blocks will miss an agent's running commentary once the model changes from Claude Opus 5 to Claude Fable 5.2. The commentary has moved into another block type. Before a given tool call, Claude Fable 5.2 returns no more than one progress-update `thinking` block holding that narration. The rendering code should look between `tool_use` blocks and show the non-empty `thinking` blocks it finds. The request also has to ask for the content through `thinking.display`, using either `"summarized"` or the beta value `"updates"`.